**Q: Breakout rooms in Zoom's Windows Meeting SDK: how many roles are there, and what are they called?**

Five. The zoom-meeting-sdk-windows skill, which is part of the partner-built Zoom plugin in Anthropic's knowledge-work-plugins repository, lists the breakout room roles as Creator, Admin, Data, Assistant and Attendee.

The skill's Breakout Rooms Guide, at `examples/breakout-rooms.md`, presents the complete breakout room workflow: creating rooms, configuring them, managing them, and joining and leaving them. If a breakout room operation fails, the skill sends you next to its Common Issues document, `troubleshooting/common-issues.md`, for the breakout room error codes.